**`claude plugin install` and `claude plugin list` on a refused entry path**

Claude Code reports a marketplace entry path that leaves the marketplace directory in two ways. `claude plugin install` prints a message that begins:

```text
Cannot install my-plugin@my-marketplace: its marketplace entry path does not stay inside the marketplace directory
```

For a plugin that is already installed, `claude plugin list` marks it `failed to load` and shows:

```text
Plugin source path refused: ./my-plugin does not stay inside its marketplace directory. Check that the marketplace entry has a plain relative path.
```